**What fields does a tool need, and where do I put it?**

*Claude API. Minimum tool shape and where it goes in the request?*

A tool, which is a function you expose for Claude to call, is declared as a JSON schema with three parts. `name` identifies it, `description` says what it does, and `input_schema` lays out the inputs it takes. Tools travel in the request body as an array called `tools`. With the Claude TypeScript SDK, where `client` is your SDK client and `messages` is the conversation so far:

```typescript
const tools = [
  {
    name: "get_weather",
    description: "Get today's current weather for a city.",
    input_schema: {
      type: "object",
      properties: {
        city: { type: "string", description: "The city to check" }
      },
      required: ["city"]
    }
  }
];

const response = await client.messages.create({
  model: "claude-sonnet-5",
  max_tokens: 1024,
  messages,
  tools,
});
```